**Q: Now that the MCP Skills extension is published, how does the group behind it judge success? Surely a finished spec isn't the only measure.**

The specification is one of three success criteria for the Skills Over MCP Working Group. That one, a published Resources-based Skills extension, was achieved with Final SEP-2640. The other two concern working software built on the Model Context Protocol (MCP):

- **Implementation** means SDK and host implementations that pass the applicable conformance scenarios. The Skills conformance scenarios were merged on September 11, 2026.
- **Interoperability** means independent MCP servers and clients that discover and load skills consistently.

The group can document patterns, but requiring specific client behavior is outside its scope.